Fiona administers her firm's Azure environment, where the team uses Claude through Microsoft Foundry. She is adapting a colleague's script that shows a skill's revision history, and the script puts its key in an `Authorization: Bearer` header aimed at `api.anthropic.com`.

The Microsoft Foundry form of the List Skill Versions request differs in host, path prefix and authentication header:

```bash
curl https://$ANTHROPIC_FOUNDRY_RESOURCE.services.ai.azure.com/anthropic/v1/skills/$SKILL_ID/versions \
    -H 'anthropic-version: 2026-10-21' \
    -H "api-key: $ANTHROPIC_FOUNDRY_API_KEY"
```

The host begins with the Foundry resource name and ends in `services.ai.azure.com`. The path gains an `/anthropic` prefix before `/v1/skills/$SKILL_ID/versions`. The Foundry key is sent in a header called `api-key`, with no "Bearer" in front of it. Fiona keeps the `anthropic-version: 2026-10-21` line as it was, fills in the resource, key and skill ID variables, and swaps this command into the script.